A consultant named Odile advises three clients, a trial boutique, a company legal department and a university clinic, on which of their paid systems pair with Anthropic's Claude for Legal plugins.

For the boutique's `litigation-legal` plugin, Everlaw supplies e-discovery productions, tagged sets and chronologies, and Aurora supplies clinic-style matter management and calendaring. Despite that description, Aurora is listed for `litigation-legal`. The company can use TopCounsel, which covers matter routing and the outside counsel panel, with `commercial-legal`, `corporate-legal` and `litigation-legal`. The clinic's `legal-clinic` plugin connects to Courtroom5 for self-represented litigant workflow. Lawve AI, which offers contract review assist and clause libraries, is attached to `legal-builder-hub`.

Odile notes one shared condition. All five connectors are marked "customer subscription", so each client needs its own account and API key, configured in the plugin's `.mcp.json` or via `claude mcp` in Claude Code.